# What starts a Code Review review

Claude's Code Review service runs on GitHub repositories that a Claude organization has enabled. An Owner or Claude Ship admin sets each repository to **Manual**, **Once after PR creation** or **After every push**. The events below start a review, each under its own conditions.

| Event | Condition |
| :- | :- |
| Opening or reopening a pull request, or marking a draft ready | Repository set to **Once after PR creation** or **After every push** |
| Pushing a commit | Repository set to **After every push**, or the pull request subscribed with `@claude review always` |
| Commenting a command such as `@claude review` | Any mode, including **Manual** |
| Clicking **Re-run** on the **Claude Code Review** check run | After a failure, a timeout, or a push that kept the earlier result; same-repository branches only |
| Automatic retry | Once, after a review's session was interrupted |

Two kinds of pull request fall outside the automatic triggers: drafts and those from forks. Both need a comment command. For a fork, **Re-run** is unavailable too, since the branch is not in the same repository.

The push row has an exception. If the pull request adds and removes the same lines after the push as before it, Code Review can keep the earlier result and skip a new review.

The `@claude review always` command does two things: it starts a review and subscribes the pull request, so that future pushes trigger reviews. This lets one high-priority pull request in a **Manual** repository be reviewed on pushes without a change to the repository setting. Commented on a draft, the subscription takes effect when the draft is marked ready.

The retry needs no action from you. The check run's summary states when it is happening.